**How the IRC's offline health dashboard is built, used and updated**

The International Rescue Committee (IRC), a humanitarian nonprofit, used Claude to make health dashboards for its pilot in Burkina Faso. The workflow has four stages.

1. **Start from the team's indicators.** The Burkina Faso team supplied a list of 15 core indicators. From that list, the IRC used Claude to create a customized visualization template, rendered as a single HTML file. The finished dashboards cover more than 15 core health and reproductive health indicators, and Ministry of Health facilities did not have to change how they collect data.

2. **Send the file.** Kristy Crabtree, the IRC's global lead of technology for programs, called it "a super light file" that she can send to a facility manager.

3. **Load the data locally.** Staff drag the facility's Excel file and drop it into the dashboard. This step needs neither connectivity nor coding. What they load is aggregate facility data, not individual patient records, and it is not sent externally or stored on Claude's servers.

4. **Revise in natural language.** When health facility teams ask for changes, IRC Measurement Advisor Banny Attiey, the local measurement focal point in Burkina Faso, updates the dashboard using natural language. Attiey said the team could steer the data presentation in the desired direction "without needing any special expertise."

Engineers appear at none of these stages. According to Crabtree, building and customizing an HTML dashboard the traditional way would have required them and would have been costly. Given how many facilities would need unique visualizations, she said, "we just wouldn't have gone down that road." Claude let the team prototype and adapt the tool directly.